A backend lead named Tomás starts every Claude Code session by pasting the same paragraph: use the team's naming style, keep functions short, explain database changes before making them. Tired of the ritual, he goes looking for Claude Code's built-in instructions so that he can read them and edit his rules in.

He won't find them, because Claude Code's system prompt isn't published. Claude Code provides two supported ways to give Claude standing instructions instead. The first is `CLAUDE.md` files, so Tomás can write his paragraph into a `CLAUDE.md` file and stop pasting it. The second is the `--append-system-prompt` flag, which he can pass on the command line when he starts `claude`. Neither route requires him to see or alter the unpublished prompt.